**Descriptive names for Claude tool functions**

"Use descriptive names" is a best practice for tool functions, the Python functions that Claude can call for extra information or actions. It applies to the function name and to the parameter names alike: each should clearly indicate its purpose. This signature, from a date/time tool for Claude on Google Cloud's Vertex AI, follows the rule:

```python
def get_current_datetime(date_format="%Y-%m-%d %H:%M:%S"):
```

The name `get_current_datetime` says what the function returns, and `date_format` says what the argument controls.